**cosign wants a signer identity and an issuer. Which values match Anthropic's MCP tunnel releases, and can I hardcode them?**

For the Claude Enterprise MCP tunnel chart and its two images, `tunnel-gateway` and `tunnel-client`, pass these flags to both `cosign verify` and `cosign verify-attestation --type slsaprovenance1`, using cosign 3 or later:

```bash
--certificate-identity-regexp '^https://github\.com/anthropics/(mcp-gateway|tunnel)/\.github/workflows/publish\.yml@refs/heads/main$' \
--certificate-oidc-issuer https://token.actions.githubusercontent.com
```

Keep the single quotes around the regular expression as shown. If you hardcode the identity in a pipeline, know that it isn't guaranteed to stay the same: should the signing identity change, the MCP tunnel releases page gives the new value for `--certificate-identity-regexp`. You take the chart version and digests from that page as well.